**Briefing: the Fibery plugin in the Claude marketplace**

Fibery is listed as a plugin in the Claude marketplace on claude.com, at https://claude.com/marketplace/plugins/fibery, where the page carries an "Add to Claude" button. The listing makes two claims about what the plugin does. The first concerns setup: a user describes how their organization works, and the plugin gets it running in Fibery. The second concerns review, and the listing states it in four words: "Also audits your workspace."

Four kinds of organization are named as the plugin's users: a company, a team, a shop or a club. The processes that the listing mentions are varied as well. Its range runs "from sales and OKRs to repair orders, production queues and volunteer programs," where OKRs are objectives and key results. That makes five named examples:

- sales
- OKRs
- repair orders
- production queues
- volunteer programs

Under the heading "What's included," the listing shows two components, named fibery-architect and fibery-health. They line up with the two claims above. Getting a described process running in Fibery corresponds to fibery-architect, which designs and builds, while the workspace audit corresponds to fibery-health, which checks. Someone who adds the Fibery plugin to Claude therefore gets one component for building in a Fibery workspace and one for examining a workspace or a Space within Fibery.